A customer support lead opens Claude one morning and finds that the chart of his busiest hours has vanished, along with the list of models he uses. His monthly dollar figure is still there. He has a usage-based seat on a Claude Enterprise plan and assumes something broke.

This pattern matches Member analytics being turned off for his organization. With that setting off, users no longer see these items in Settings > Usage: the hourly view, the comparison with last week, their daily spend, and which products, models, and skills they use. They still see their spend this month, any spend limits, and their signed-in devices.

To get the breakdowns back, he can ask an Owner, the Primary Owner, or someone in a custom role with Billing set to "Can manage"; the setting applies organization-wide.